Getting a number where the schema says number, and a string where it says string, is a matter of validating tool parameters before they reach application code. The Claude API does this validation for any tool whose definition includes `strict: true`. On a supported model, `claude-sonnet-5-6` for instance, a response that stops with `tool_use` then holds inputs matching that tool's JSON Schema. The feature is called strict tool use.